A robotics shop runs two coding agents on older Claude Opus models. One handles routine fixes and nearly always succeeds; the other attempts hard terminal jobs and usually fails. Its engineer wants to know where an upgrade's saving would come from in each case.

For the routine agent, the cost of each attempt decides it. On Anthropic's SWE-bench Pro subset, Claude Opus 5 at its default `high` effort solved 91.9% of tasks and Claude Opus 5.5 at its default `medium` solved 92.8%. The scores were about the same, but the newer model cost 78% less per solved task.

For the struggling agent, the pass rate decides it, since failed attempts are billed too. On Terminal-Bench 3 at `high` effort, moving from Claude Opus 4.8 to Claude Opus 5 raised tasks solved from 15% to 41% and lowered cost per solved task from $63 to $28 USD, a 56% saving.